Every time Aisha finishes a change in her code editor, she leaves it, opens her testing dashboard in a browser, starts a run, and then returns to her code. The jumping between windows breaks her concentration, and she asks whether testing could come to the tools she already has open.

BrowserStack's plugin in the Claude marketplace addresses this. Its listing says it connects the BrowserStack Test Platform to AI tools such as IDEs (code editors for development), LLMs (large language models), or agentic workflows. The listing claims this means less context switching, for two reasons: all project context stays in one place, and users trigger actions directly from their IDE or LLM. For Aisha, that means starting test actions from the editor she is already writing in.